Partner applications, pending referrals and pending deal registrations can all be waiting on a customer admin's approval. In the Claude marketplace plugin EULER for Partner Managers, one skill gathers these items with EULER MCP tools and arranges them into a prioritized, age-sorted worklist. The skill that does this goes by the name `pending-approvals-triage`.